Which address goes into the setup command? A developer at a 3D-printing service asks this while adding workers to a self-hosted Claude Managed Agents server. The quickstart stack runs on an office server, and she hasn't decided whether the workers that execute the agent's tools will live beside it or on a separate box.

The `-base-url` flag of `cma-server-admin bootstrap`, the admin CLI command that creates an environment and its key, takes the address where workers reach the server. Placement decides the value:

- **Same machine as the quickstart stack:** `http://127.0.0.1:8400`
- **Another machine:** the `https` address of the TLS proxy placed in front of the server

One more constraint follows. The admin CLI calls the server at that very address, so she must run the command on a machine that can reach whichever address she passes.